**Our Enterprise Admin Console setup has developers do a second sign-in for the gateway or the cloud provider. Can Claude Code show whether that second one worked?**

Yes, `/status` in Claude Code has rows for it, and the row to read depends on your setup. When developers sign in through your organization's identity provider, look at **Gateway sign-in**, which lists the developer's sign-in name along with the identity provider's host. When Claude Code itself signs developers in to your cloud provider, look at **Google Cloud sign-in** or **Microsoft Foundry sign-in** instead. That row should read `signed in`. Ask a developer to start `claude`, run `/status`, and tell you what the matching row says.